**Where the "Where you are" answers go in the law-student plugin**

"Where you are" is Part 1 of `/law-student:cold-start-interview`, the setup interview of Anthropic's claude-for-legal law-student plugin. The answers given there feed `/law-student:study-plan` and `/law-student:outline-builder`. Each class the student lists becomes a scheduled study block. The exam format recorded for a class drives what two further skills prepare the student for: `/law-student:exam-forecast`, which draws on patterns in past exams, and `/law-student:irac-practice`, which grades essays written in the IRAC legal-analysis structure.